Following a merger, a manufacturing company wants its Zoom account to reflect its business units. Rafael, the integration engineer, needs to create each unit, place people in it and later report who belongs where.

The Zoom Users API has a Divisions tag with seven operations, listed in the Zoom plugin in Anthropic's knowledge-work-plugins repository. Divisions are listed with GET and created with POST at `/divisions`. A single division is read, updated and deleted with GET, PATCH and DELETE on `/divisions/{divisionId}`. Membership uses one more path with two methods:

```
GET  /divisions/{divisionId}/users   listDivisionMembers
POST /divisions/{divisionId}/users   assigndivisionMember
```

GET lists division members, and POST assigns a division. The path ends in `users`, where the group endpoints use `members`. Rafael would create each division first, call the POST to assign it, and use the GET for his report.